New engineers at a board-game publisher get a one-page cheat sheet of the Claude features used in the company's rules-explainer app, listing each feature's status and retention label. The developer who maintains it has reached the row for Claude reasoning through a rules dispute before it answers, and is about to type a plain "yes" in the retention column.

That row describes thinking, the Claude Platform feature that lets Claude work through a problem ahead of its answer. Its status is stable, and it is eligible for zero data retention (ZDR). The eligibility carries a qualifier: restrictions apply to Covered Models. A bare "yes" drops that condition, so the accurate entry reads "ZDR eligible; restrictions apply to Covered Models." Anyone who switches the app to another model can then see that it matters whether the model is a Covered Model.